For organizations that don't meet the data retention requirement of Claude Opus 5.6, the advisor to choose in the Claude API's beta advisor tool is `claude-opus-5-5`. Consider a request whose top-level executor model is `claude-opus-4-8`. Both Opus 5.5 and Opus 5.6 are valid advisors for it, yet `claude-opus-5-6` fails with `400 invalid_request_error` for such an organization. This excerpt shows the corrected setup:

```json
{
  "model": "claude-opus-4-8",
  "tools": [
    {"type": "advisor_20260301", "name": "advisor", "model": "claude-opus-5-5"}
  ]
}
```